**New to the Claude SDK toolsets. `configs` and `tool_configs` sound like the same thing. Which one do I put `cache_control` in, and where does `confirm` fit?**

`cache_control` goes in `tool_configs` (`toolConfigs` in TypeScript). That option sets fields on the toolset's entry in the request's `tools` list.

`configs` does a different job: it decides which members, meaning the individual tools inside the toolset, are enabled. Use it to turn tools off.

`confirm` is a callable you provide, and it approves or refuses each call.

All three are constructor options on both the browser toolset class and the computer toolset class, which are in beta in the Python and TypeScript SDKs. `configs` and `confirm` are spelled identically in the two languages.